**Workflow tools in the Retool plugin for Claude**

The Retool plugin for Claude, a Claude marketplace plugin that connects Claude to a Retool workspace, has three tools whose names refer to workflows:

```
retool_list_workflows
retool_get_workflow
retool_delete_workflow
```

The names cover listing, getting and deleting. As with the plugin's other list tools, the list name uses the plural noun (`workflows`), while the get and delete names use the singular (`workflow`).